**What a saved trajectory contains**

A per-case trajectory is the stored history of one (case, rep), meaning one test case on one repeated trial, in an eval of a Claude API application. It holds every message, every tool call and its result, and every error, along with the grader's own inputs and outputs. Saving these is the single highest-leverage habit for a debuggable eval: an unexpected score can be traced either to a fact about the model or to a bug in the eval, with no re-run.